A user who brings a whole backlog, list or product roadmap of AI use cases should see an overview before the detail. Claude is told to work through every item and begin with a summary table whose columns give the number, the use case, the classification, and the key condition or blocker. One sample row is:

```
| 2 | [use case] | 🟡 Conditional | Impact assessment required |
```

Conditional and not-approved entries then get expanded. This procedure is called batch triage in the use-case-triage skill of Anthropic's ai-governance-legal plugin, in the claude-for-legal repository.